**Does Anthropic's agent guide say to pick one architecture pattern and never combine it with others?**

No. Anthropic's Building Effective AI Agents guide tells teams, "you are not bound by the simple architecture patterns," such as single agents, sequential workflows and parallel workflows. The advice comes with a condition: business needs have to justify the added complexity. When they do, the guide says, combining patterns strategically can unlock capabilities that single approaches cannot achieve. One combination it describes has simple agents handling routine tasks and automatically triggering a multi-agent system on edge cases. Whether to build something like that depends on whether your business needs warrant the extra complexity.